# Questions and answers on counting positions in the Claude prompt cache

Prompt caching in the Claude Messages API saves prompt prefixes at breakpoints, which are blocks marked with `cache_control`. When a request's breakpoint has no matching entry, the system walks backward through earlier positions, a search called the lookback.

**In what order is the prefix assembled?**
It runs `tools` first, `system` second and `messages` last. The three levels are hierarchical, and each one builds on what precedes it.

**Does marking block 15 also cache blocks 1 through 14 as separate entries?**
No. That marker writes exactly one entry, a hash of the whole prefix ending at block 15. A later lookback can match at block 15, but this write leaves nothing to match at block 12 or block 7.

**How far back does the search reach?**
It covers 20 positions per breakpoint, including the breakpoint. From block 35, the last position examined is block 16. An entry at block 15 is missed by one, unless a second breakpoint on block 15 opens a new window there.

**What happens once the 20 checks fail?**
Checking resumes from the next explicit breakpoint if the request has one. Otherwise it stops, and there is no cache hit.

**Does every tool block use up a position?**
On the Claude API, an unbroken run of `tool_use` blocks counts once, and an unbroken run of `tool_result` blocks also counts once. A run of 25 consecutive `tool_use` blocks takes one position, and the 25 consecutive `tool_result` blocks that follow take one more. Heavy parallel tool calling alone therefore doesn't move the prior request's entry outside the window.